Years ago, the author of a fishing-charter booking bot wrote a small module that builds network objects by hand and passes them to the Claude client. His successor is upgrading the client and wants to know whether that module deserves a second look.

It does, because the HTTP layer changed. The 0.x releases of `anthropic`, the Python SDK for the Claude API, made their requests through `httpx`. In 1.x that layer is `httpx2`, a maintained fork of the same library. Modules that may hand `httpx` objects to the SDK can be located with literal searches:

```bash
rg -n -F "import httpx"
rg -n -F "from httpx"
```

The swap also reaches test mocks and tracing tools that patch `httpx`, such as `respx` or `HTTPXClientInstrumentor`. They silently stop seeing SDK traffic under 1.x, so they belong on the same review list.